**The `"thinking.type.disabled" is not supported` error**

The Claude API returns this 400 `invalid_request_error` when `thinking: {"type": "disabled"}` reaches a model with thinking always on, meaning one whose thinking can't be switched off. The full message is:

```text
"thinking.type.disabled" is not supported for this model. Use "thinking.type.adaptive" and to minimize thinking, set "output_config.effort" to "low".
```

Deleting the `thinking` field from the request clears the error and gives adaptive thinking. In the C# and Go SDKs, that field is spelled `Thinking`. Claude Mythos Preview words the message differently but takes the same fix.